**Q: Our agents keep saying "scroll down a bit" during cobrowse sessions. Is there a way in Zoom's SDK for them to do the scrolling themselves?**

The Zoom Cobrowse SDK has a feature for this called remote assist, which lets the agent scroll the customer's page when it is enabled. You turn it on through the `remoteAssist` object in the init settings, as shown in the get-started guide of the Zoom plugin (anthropics/knowledge-work-plugins):

```javascript
const settings = {
  remoteAssist: {
    enable: true,
    enableCustomerConsent: true,        // Customer must approve
    remoteAssistTypes: ['scroll_page']
  }
};
```

Here `enable: true` activates the feature and `remoteAssistTypes` lists `'scroll_page'`. With `enableCustomerConsent: true`, the customer must approve.